# Case Study: Reviving an Old Text-Generation Script on `anthropic` Python SDK 1.x

A small team keeps a script that summarizes support tickets with the Claude API. It was written for the 0.x line of the `anthropic` Python SDK, and four things stand between it and 1.x.

The manifest comes first. The team moves the `anthropic` requirement to 1.x in the pin style the file already follows, regenerates the lockfile, and lifts both the Python floor and the CI matrix to 3.10, the minimum for 1.x.

The oldest function builds a prompt from `HUMAN_PROMPT` and `AI_PROMPT` and sends it with `completions.create`. All three break on 1.x, so the function is ported to the Messages API. The port needs a model for the new call, and the developer raises that choice with the script's owner.

That function also passed `temperature` and `top_p`. On 1.x these two, along with `top_k`, cannot remain as arguments to SDK calls. Relocating them to `extra_body` is justified only if three conditions hold at once: the code still sends API version `2023-06-01` after the upgrade, the call pins an older model, and it visibly depends on the setting. SDK 1.x does send `2023-06-01`, but nothing in this script depends on the values, so they are deleted.

A newer function requests structured output with a raw dict, and its argument moves:

```python
# 0.x argument
output_format={...}
# 1.x argument
output_config={"format": ...}
```

The same rewrite applies to raw dicts given to helper methods. One helper call passes a model class through `output_format=Model`, and that form stays untouched.